# Before and After: Precise Wording in Claude Skills

Anthropic's "The Complete Guide to Building Skills for Claude" teaches several fixes through paired examples. Each pair concerns SKILL.md, the file that holds a skill's name, description and instructions, and each corrects a different failure.

**The name, which can block an upload**

```yaml
# Wrong
name: My Cool Skill

# Correct
name: my-cool-skill
```

The first version contains spaces and capitals, which cause the error "Invalid skill name."

**The description, which can make a skill load for unrelated queries**

```yaml
# Too broad
description: Processes documents

# More specific
description: Processes PDF legal documents for contract review
```

The revision states a file format, a kind of document and a purpose. A companion technique is clarifying scope, which the guide illustrates with a payment skill:

```yaml
description: PayFlow payment processing for e-commerce. Use specifically for online payment workflows, not for general financial queries.
```

**The instructions, which Claude may not follow once the skill has loaded**

```markdown
# Bad
Make sure to validate things properly

# Good
CRITICAL: Before calling create_project, verify:
- Project name is non-empty
- At least one team member assigned
- Start date is not in the past
```

Ambiguous language is one of the common causes that the guide gives for unfollowed instructions. The bad version leaves "things" and "properly" undefined, whereas the good one says when the check happens, before the `create_project` call, and lists three concrete conditions.

The pairs cover three successive stages: whether the skill uploads, whether it loads for the right requests, and whether its instructions are carried out.